Sofia, a data engineer, has a scripted job in which Claude Code must run shell commands to rebuild a project and check the output. She wants those commands to go ahead with nobody approving them.

She can list `Bash` in `--allowedTools`, the flag that lets Claude use named tools without a permission prompt in a non-interactive `claude -p` run:

```bash
claude -p "Rebuild the project and report any errors" --allowedTools "Bash"
```

With `Bash` listed, Claude can run most shell commands without asking. The word "most" is deliberate, so Sofia shouldn't count on every command being covered. The permission mode also matters: in auto mode and plan mode, a classifier model can review the commands first. If she adds `--permission-mode auto` to this job, that review can still take place.